**When streaming from the Claude API, does each citation update resend the full list for the block, or do I build it up myself?**

You build it up. Streamed citations travel inside `content_block_delta` events, as a delta whose type is `citations_delta`. Every such delta holds exactly one citation, and your client appends it to the `citations` list of the current `text` content block. Overwriting the list on each event would leave only the last citation. In Python, working with event data already parsed from JSON:

```python
def apply_delta(block, event):
    delta = event["delta"]
    if delta["type"] == "citations_delta":
        block.setdefault("citations", []).append(delta["citation"])
    elif delta["type"] == "text_delta":
        block["text"] += delta["text"]
```